**Q: Does Anthropic's prompt engineering guide deal with every goal I might set for a Claude application?**

No, its scope is narrower than that. The guide concentrates on success criteria that are controllable through prompt engineering. Success criteria are your definition of a good result for your use case, and only some of them are best addressed by changing the prompt. For the rest, a different kind of change may serve better. Latency and cost illustrate this, because picking another model is sometimes the easier way to improve them. A practical step is to go through your list of criteria, mark the ones that prompt changes can influence, and apply the guide's advice to those.